**All I really want is Claude reviewing our pull requests automatically. I'd prefer not to write and look after YAML for it. Is the GitHub Action my only choice?**

No, look at Code Review. It provides automatic review on every pull request, and you don't write or maintain a workflow file.

Claude Code GitHub Actions, the `anthropics/claude-code-action` integration, is a different product that you configure with workflow files in your repository. It fits when you want Claude to answer `@claude` mentions, turn issues into pull requests, fix bugs from a comment, or run a prompt on a GitHub event. For pull request review alone with no workflow upkeep, Code Review matches what you described.